Sumo Logic, the plugin for Claude Code, does its work using the Sumo Logic MCP server. According to its listing in the Claude plugin marketplace, it covers five activities: investigating logs, analyzing incidents, checking alerts, reviewing security insights, and managing dashboards. The listing groups these under the description "Sumo Logic observability for Claude Code."